A father watches his daughter teach herself subjects that no school exam covers, and he wonders whether that knowledge could ever count on paper. Madhav Chavan, co-founder of the education nonprofit Pratham, envisions a system where students can eventually be tested on any topic, not only what the curriculum prescribes, and receive a credential for what they actually know. He sees assessment, as in Pratham's Claude-powered Anytime Testing Machine (ATM), as the starting point. In his words, "AI tools like Claude give us a way to reimagine learning for students who do not have access to advanced educational resources." Chavan also said that "the ATM innovation will help children verify and authenticate their knowledge beyond the textbooks." The any-topic credential is his vision for the future, not a reported result.